The federation error and the 403 `permission_error` are two different web identity failures on Claude Platform on AWS. A federation error affects every request from an AWS account in which outbound web identity federation was never enabled. Enabling it is done once for each account, and Amazon Bedrock has no such step. The 403 `permission_error` concerns the calling principal: it appears when that principal lacks `sts:GetWebIdentityToken` or `sts:TagGetWebIdentityToken`, and its message names the action that was denied.